In a typical Model Context Protocol (MCP) architecture, the MCP client sits inside the application's own server. From there it communicates in both directions with an MCP server, which is the component that provides tools. With an MCP server for GitHub, for example, the client held by the application's server sends requests to the GitHub MCP server and receives its replies.